**Q: Sometimes I start Claude Code on a flaky connection and my company's MCP servers are missing, even though they loaded yesterday. Shouldn't they be cached?**

The `managedMcpServers` block, which provides remote MCP servers through server-managed settings in Claude Code v2.1.259 or later, is cached, but the cached copy doesn't apply until the session's fetch confirms the payload. Claude Code waits up to 30 seconds for that fetch before connecting MCP servers.

When the fetch fails or times out, the session starts without your organization's servers, and `/status` says so. The servers connect once a later fetch confirms them.